**My searches through the Zoom plugin's MCP server run without errors, but nothing useful about my meetings comes back. Any ideas?**

The Zoom plugin's zoom-mcp runbook lists two likely causes for search that returns no useful meeting content: AI Companion features are missing, or the data isn't indexed.

It suggests three remedies. You can enable Smart Recording and Meeting Summary, which are found in the Zoom web portal under Admin → Account Management → Account Settings → AI Companion. You can widen the search window. Or you can fall back to the `recordings_list` tool instead of search.